**Reporting on a stopped or interrupted Auto-FL campaign**

A stopped or interrupted Auto-FL campaign in NVIDIA FLARE (NVFLARE) can be written up with a skill from the NVIDIA FLARE plugin for Claude. The results include a JSON summary and a refreshed progress plot, together with a literature-outcome synthesis and a final report that the skill's description calls reproducible. The skill that generates them is `nvflare-autofl-report`.